Community Property, the California distinctions in Civil Procedure and Evidence, and California Professional Responsibility are state-specific essay subjects that a California bar candidate faces. They appear because California administers an exam of its own, not the Uniform Bar Exam, combining the GBX with those essays and a Performance Test. This description of the California exam comes from the `bar-prep-questions` skill, found in the Law Student plugin of Anthropic's claude-for-legal GitHub repository.